**Shape of an async tool error in the Messages API**

`invalid_request_error`, sent with status 400, is the type of async tool errors such as the wait tool errors. The Claude Messages API returns it ahead of any call to Claude. Most of these messages open with a path to the block or field at fault: `messages.2.content.0` identifies the first block of the third message. There is one further case on a message thread, where a request that sends a result can receive a 404, `thread_not_found`.